**`prompt-audit` and the parameter check**

`prompt-audit` is the procedure for reviewing a Claude app's existing prompt for dated content. It forms one half of the audit step in an eval-driven cost-reduction search. The other half examines the request parameters that the app sends and compares them with the current Claude API surface, which catches legacy settings such as an outdated thinking configuration. Both halves should be complete before the team records a measurement that it intends to keep.